**Q: We have zero connectors set up, only a folder of scheduled exports. I believe data-consolidate still gives a full result from that. Correct?**

Correct. The data-consolidate skill in the Claude for Manufacturing plugin joins a plant's data into one working dataset, and when no connector is available at all it runs on the export folder alone. The skill regards that file-only run as "a complete outcome." Its one added instruction for this case is that Claude state which sources were file-sourced, so the reader knows the data came from exports and not from a live connection.